**Mods on Bedrock, Agent Platform, Foundry, or a gateway in VS Code**

Teams running Claude Code through Microsoft Foundry, Amazon Bedrock, Google Cloud's Agent Platform, or a Claude apps gateway may find that a mod's drawing never shows in VS Code. What these sessions share is that they skip fetching feature flags. Two remedies exist. One is opening VS Code's integrated terminal and starting `claude` there. The other is updating the VS Code extension, because the missing drawings occur only when a session without feature flags meets an extension older than 2.1.304.